**I usually read through a plugin before installing it. My understanding is that CallMeMCP Phone has no code to read because everything runs on a hosted server. Have I got that correct?**

Yes, that matches how the Claude marketplace listing describes it: "Hosted MCP at callmemcp.com, no code in this plugin." CallMeMCP Phone, which lets an agent call or text your iPhone or Android phone and receive your spoken answer as text, connects to that hosted MCP instead of shipping code of its own. There is one further requirement. The listing says the plugin needs the /call-me app from callmemcp.com, so you have to get that app as well for the plugin to work.